The adoption checklist closes a draft AI usage policy from policy-starter, a skill in Anthropic's ai-governance-legal plugin. Claude is told to pull its items from the governance team and escalation section of the practice profile (the team's configuration file) and not to invent them. Typical items are review by the GC or managing partner, by IT/security, and by HR for enforcement and training sections; board or executive committee approval if required; training materials and announcement drafted; effective date set; review cadence calendared (annual is typical); and, once adopted, adding the policy to the profile's `## AI policy commitments` section.